# Version lookup: which Claude Desktop release introduced it?

A missing feature in Claude Desktop is sometimes a matter of version. This timeline covers four releases from 2026-06-25 to 2026-07-02, oldest first.

**v1.15962.0 (2026-06-25).** Scheduling a local routine in the Code tab gained support for custom cron expressions. SSH sessions, which are Code tab sessions on a remote host, received "Open in VS Code", "Open in Cursor" and similar actions in the file panel, file tree, plan panel, titlebar and sidebar.

**v1.17377.1 (2026-06-30).** Claude Desktop became available on Linux as a .deb package for Debian and Ubuntu, on both x64 and arm64. SSH sessions added an integrated terminal pane along with inline image previews in the transcript.

**v1.17377.2 (2026-07-01).** On third-party (3P) deployments, Claude Fable 5 joined the model picker. It appeared for organizations with access to the model.

**v1.18286.0 (2026-07-02).** Queued messages in the Code tab could be reordered by dragging, and Steer began working for messages that include images.

Three quick checks show how to read the list:

- A user whose SSH session offers "Open in Cursor" but has no integrated terminal pane may be on a v1.15962 build, because the terminal pane came with v1.17377.1.
- A 3P user on v1.17377.2 who can't find Claude Fable 5 should confirm that the organization has access, since the version alone wasn't the only condition.
- An Ubuntu user on an arm64 machine was covered by the first Linux release, v1.17377.1.